Claude Opus 5.5 analyzes a financial plan best when all of the documents are uploaded at once. The model synthesizes across the whole set before building anything, looking for interactions among tax returns, investment statements and Social Security estimates that cascade through each other. A more complete set lets Opus 5.5 find more of these connections, which makes the analysis stronger.